# Lecture notes: who runs a tool when Claude asks for one

**Two kinds of tool.** The Claude API shapes its response according to the kind of tool involved. Claude runs a server tool internally and works the results into its response. A client tool is executed by the application, so the response carries a request for it.

**Recognizing the request.** A client tool call has two marks: `stop_reason` equals `tool_use`, and the content holds at least one `tool_use` block. Ordinary text can precede the block, as in this response:

```json
{
  "id": "msg_01Aq9w938a90dw8q",
  "model": "claude-opus-5-6",
  "stop_reason": "tool_use",
  "role": "assistant",
  "content": [
    { "type": "text", "text": "Let me see when that train leaves." },
    {
      "type": "tool_use",
      "id": "toolu_01A09q90qw90lq917835lq9",
      "name": "next_departure",
      "input": { "station": "Central" }
    }
  ]
}
```

**Reading the block.** The tool to execute is given by `name`. Its arguments are in `input`, an object that follows the `input_schema` declared for that tool. The `id` is unique to this one block, and the application needs it afterward to pair the result with the call.

**Who does the work.** There are two options. The tool runner in the SDK executes the tools and sends their results for you. The alternative is your own code, which parses `tool_use` blocks and replies with `tool_result` blocks, reporting errors as well as successes. The second route is meant for applications that need custom control over how tools execute.

**Why hand-written code is a loop.** Once the results arrive, Claude uses them to carry on with its response, and that continuation may contain further tool calls. In the train example, a departure time could be followed by a fare lookup. Manual code therefore inspects `stop_reason` on every response and, each time the value is `tool_use`, runs the requested tools and sends their results again.